**Questions Teams Ask Before Hillclimbing on a Claude API Eval**

A hillclimb is a series of rounds in which a prompt or configuration is changed and re-scored against an eval, the test suite that measures an application built on the Claude API. These questions come up before round 1.

*Our eval prints clean, precise scores. Isn't that enough?*

No. A broken eval also produces confident-looking numbers, and they point in the wrong direction. Check that the eval is sound before letting it choose between models, prompts or configurations.

*Won't several rounds of optimization wash out a flaw?*

They make it worse. Hillclimbing over a broken eval multiplies the misdirection. What "improves" is an artifact of the eval, and the team ends up with nothing real to ship.

*We audited when we built it. Do we have to audit again?*

Yes. Run the eval health checklist once more at two points: before the first full paid pass of the eval, and before round 1 of a hillclimb. This applies whether the eval was newly written or inherited.

*Is the checklist meant for authors or for reviewers?*

Both use it. For someone writing a new eval, each item is a construction requirement that the runner, grader and case set should satisfy by default, without waiting for a reviewer to flag it. For someone handed an existing eval, the same list is the verification pass to complete before building anything on top.

*We have a deadline. Is the hour worth it?*

The most surprising eval results usually turn out to be bugs in the eval and not facts about the model. One hour of auditing at the start routinely saves days spent chasing differences that were never real.